**How to get current documentation into a prompt with the Context7 plugin**

The Context7 plugin, listed in the Claude marketplace, gives access to Upstash's Context7 MCP (Model Context Protocol) server, which brings version-specific documentation and code examples from source repositories into a language model's context. These steps cover connecting to it and prompting with it.

1. **Leave out the local runtime.** The plugin connects to a remote MCP server that Context7 hosts at https://mcp.context7.com/mcp. No local Node.js or npx is required.

2. **Authenticate.** Complete authentication with Context7 when you are prompted to do so.

3. **Add the phrase.** Whenever a prompt needs current documentation, add "use context7" to it. The plugin's marketplace listing gives two examples, each with the phrase placed after the task:

```
Create a Next.js middleware that checks for a valid JWT in cookies. use context7
```

```
Configure a Cloudflare Worker script to cache JSON API responses. use context7
```

4. **Mention a version if one matters.** You can target a specific version of a library by mentioning that version in the prompt.

5. **Name the exact library if you want to fix it.** The listing shows this phrasing for specifying a library exactly:

```
use library /supabase/supabase for API and docs
```

Steps 4 and 5 are optional. Adding "use context7" is the basic way to use the plugin, and a version or an exact library narrows what you are asking for.